A warehouse inventory agent on Claude Haiku 4.5 runs scripts through the code execution tool. Its developer now wants those scripts to call the app's own stock-lookup tool directly and assumes that ability comes with running code. The Claude Models API treats these as two separate checks within `capabilities`.

`server_tools.code_execution.supported` says whether the model accepts at least one version of the code execution tool. The top-level `code_execution` capability answers another question: can code that Claude runs in that tool call the request's other tools, as in programmatic tool calling?

For Claude Haiku 4.5, `server_tools.code_execution.supported` is `true` while `code_execution.supported` is `false`. The model can run code, but that code can't invoke the stock-lookup tool. For this design, the developer needs a model whose top-level `code_execution.supported` is `true`.